**`model` (C#, Go: `Model`) selects the Claude version a managed agent uses**

`model` is the field of an agent definition in Claude Managed Agents (beta) that names the Claude model the agent runs on. In C# and Go it is spelled `Model`. Updating it is how an agent adopts a newly released model. The change takes effect on the next session you create, although certain cases keep the old model. This Python call updates an `agent` object that was retrieved earlier:

```python
updated_agent = client.beta.agents.update(
    agent.id,
    version=agent.version,
    model={
        "id": "claude-opus-5-6",
        "effort": "medium",
        "inference_geo": "us",
    },
)
```

Change or remove `effort` and `inference_geo` to match your own choices.